The **Compliance API** toggle is the single control for switching Anthropic's Compliance API on or off for an organization. An administrator uses it to enable the API during setup, and the same toggle turns the API off later. One exception applies: a Claude Console organization with Enterprise Frontier Safeguards can't switch the API off itself. Before using the toggle to disable the API, keep in mind that activity and transcripts that go uncaptured during the off period can't be recovered.